A friend who signed up for Claude through a referral link but never wrote to Claude added no entry for the person who shared the link. Once that friend sent a single message, the sign-up was worth one entry, provided the friend was a unique new user. The same test applied to people who arrived from a link posted on social media. This was how entries were earned in the Claude 4 Invite Contest, whose prize was four months of the Max plan.